**`coworkTabEnabled` after its deprecation date**

`coworkTabEnabled`, the deprecated "Allow tasks" key in Claude Desktop on 3P (third-party) managed configuration, is treated differently by release if it is still present after December 17, 2026. Releases that follow 4.4212 and its hot fixes will ignore it, while earlier releases go on reading it. On the releases that ignore it, people who had only Code will get the Claude tab too, unless `desktopHome` is set to off. A device profile holding nothing but settings past their deprecation date will have no effect there, as if it were not installed.